**Q: When hookify's configure command shows the list of rules, I take it each choice tells me whether the rule is on or off right now?**

That's right. In the selection prompt that the hookify plugin's configure command has Claude build, every option's label follows the format `{rule-name} (currently {enabled|disabled})`. The description under the label is a brief summary taken from the rule's message or pattern. One of the command's own example options looks like this:

```json
{
  "label": "warn-console-log (currently disabled)",
  "description": "Warns about console.log in code"
}
```

Another example pairs the label "require-tests (currently enabled)" with the description "Requires tests before stopping". The plugin lives in Anthropic's anthropics/claude-plugins-official repository.